**Zero-tools refusal and Claude Code v2.1.208**

The "Agent would be spawned with zero tools" refusal stops Claude Code from launching a subagent when every entry in its `tools` list fails to match a usable tool. Before v2.1.208, Claude Code didn't refuse. It launched the subagent with no tools, and the subagent could return an empty or confusing result.